Marguerite, an executive recruiter, installed an AI add-in five minutes ago to help with candidate emails. She is looking at desktop Outlook with no message selected and cannot find anything new to click.

She installed Claude for Outlook, which opens from a Claude button in Outlook. Two checks cover a missing button. First, she opens or selects a message and then looks for the button, keeping in mind that each Outlook client puts it in its own place, so a colleague's screen in a different client may not match hers. Second, the add-in may not appear right away in desktop Outlook, so she restarts Outlook if the button is still absent.

Once the button shows, Marguerite selects it and signs in with her Claude credentials. The add-in is available on Pro, Max, Team, and Enterprise plans, but not on the Free plan.